A quick aside in Claude Code reminded Ines, a web developer, of an old helper function that may be dead code. Confirming it means searching the repository, but the answer box she is looking at offers nowhere to reply.

That box is the `/btw` overlay, which shows one response to a side question and has no follow-up turns. To continue the thread, Ines asks another `/btw` question. Side questions have no tools, though, so they can't run the search.

For that she presses `f` once the answer appears. It starts a forked background subagent that inherits the parent conversation plus this question and answer, and it has full tool access. Ines stays in her current session and finds the fork in the panel below her prompt. The `f` key is available in local sessions only.